**`to_relative_coordinates` for Claude: safe to omit the last two arguments?**

Only on a standard-resolution-tier model. This Python helper converts a pixel position returned by Claude into [0, 1] values, and its defaults (`max_edge=1568`, `max_tokens=1568`) are the standard tier's edge and visual-token limits. For a high-resolution-tier model, pass `max_edge=2576` and `max_tokens=4784`. Mismatched limits raise no error and silently shift every coordinate. The width and height arguments describe the image you uploaded.

```python
import math


def count_image_tokens(width: int, height: int) -> int:
    return math.ceil(width / 28) * math.ceil(height / 28)


def resized_size(width, height, max_edge=1568, max_tokens=1568):
    def fits(w, h):
        return (
            math.ceil(w / 28) * 28 <= max_edge
            and math.ceil(h / 28) * 28 <= max_edge
            and count_image_tokens(w, h) <= max_tokens
        )

    if fits(width, height):
        return (width, height)
    if height > width:
        resized_h, resized_w = resized_size(height, width, max_edge, max_tokens)
        return (resized_w, resized_h)

    aspect_ratio = width / height
    lo, hi = 1, width
    while lo + 1 < hi:
        mid = (lo + hi) // 2
        if fits(mid, max(round(mid / aspect_ratio), 1)):
            lo = mid
        else:
            hi = mid
    return (lo, max(round(lo / aspect_ratio), 1))


def to_relative_coordinates(
    x, y, original_width, original_height, max_edge=1568, max_tokens=1568
):
    resized_w, resized_h = resized_size(
        original_width, original_height, max_edge, max_tokens
    )
    return (x / resized_w, y / resized_h)


standard = to_relative_coordinates(728, 400, 1920, 1080)
high_res = to_relative_coordinates(728, 400, 1920, 1080, max_edge=2576, max_tokens=4784)
```